The 510(k) Research Track is Step 2A.3b of `references/01-research-protocols.md` in the clinical-trial-protocol skill, a Claude Code skill in Anthropic's anthropics/healthcare GitHub repository that drafts preliminary trial protocols. The track covers Class I and Class II medical devices that have predicates, the previously cleared devices listed in the FDA 510(k) Database. It tells Claude to query that database for the device type and to extract data from 3-5 recent predicates, giving priority to the last 5-10 years and to devices with a similar indication.